Safely rendering a remote participant's video in the Zoom Video SDK for Windows depends on three checks per user. While iterating the list with `GetCount()` and `GetItem(i)`, the app skips the user returned by `sdk->getSessionInfo()->getMyself()`, verifies that `GetVideoPipe()` returned a pipe, and verifies that `getVideoStatus().isOn` is true.

```cpp
if (user == myself) continue;
IZoomVideoSDKRawDataPipe* pipe = user->GetVideoPipe();
if (pipe && pipe->getVideoStatus().isOn) {
    user->GetVideoCanvas()->subscribeWithView(hwnd, aspect, resolution);
}
```

The Zoom plugin's Windows API reference puts this whole loop inside the `onUserVideoStatusChanged` callback.